**Q: I'm new to Zoom's APIs. Which classic OAuth scopes let an app read Zoom Phone data without changing anything?**

The partner-built Zoom plugin in Anthropic's knowledge-work-plugins GitHub repository includes a Classic OAuth Scopes reference, taken from Zoom's developer documentation at https://developers.zoom.us/docs/integrations/oauth-scopes/. A scope is a named permission that is tied to a set of APIs. Two read scopes that the reference lists for Zoom Phone are `phone:read`, described as "View your phone information", and `phone:read:admin`, described as "View all users' phone information". The first concerns the authorizing user's own data, while the second reaches every user. The reference file is `partner-built/zoom-plugin/skills/oauth/references/classic-scopes.md`.